**Can Claude do the Claude Opus 5.6 migration for me? I'd like a dry run before it touches any files.**

Yes, the `/claude-api` command handles both. To see what would break while leaving your code as it is, run:

```text
/claude-api list what breaks moving to claude-opus-5-6. Don't edit code.
```

When you are ready for Claude to migrate the existing project, run:

```text
/claude-api migrate this project to claude-opus-5-6
```

The first prompt is useful because Messages API requests that work on your current model can return a 400 error on Claude Opus 5.6 if only the model ID changes. Reading the list shows you the scope of the work before any edits happen.